Well below 45 million was the conclusion Anthropic reached when it measured the EU audience of its online services for the six months that ended on 31 October 2025. The comparison point of 45 million comes from Article 33(1) of the DSA. The quantity that Anthropic calculated and held against that threshold was its average monthly active recipients in the European Union.